**`Sandbox settings not changed` for reasons other than invalid JSON (Claude Code)**

`Sandbox settings not changed` tells you that Claude Code couldn't save a `/sandbox` change to `.claude/settings.local.json`. When the reason in the message doesn't start with `Invalid JSON syntax in settings file`, two fixes are available:

- Restart Claude Code in a folder you can write to.
- Set the `sandbox` keys in `~/.claude/settings.json`.

The `sandbox` keys are the settings for Bash sandboxing, which limits where Claude's shell commands can write and which hosts they can reach.